In the Claude Cookbook's orchestrator-workers tutorial, a Python example published December 19, 2024, one central LLM (the orchestrator) splits a task into subtasks and hands each to a worker LLM. Its sample run started from a single request: a product description for an eco-friendly water bottle. Three separate pieces of copy came back, printed under the labels Approach 1: TECHNICAL-SPECIFICATIONS, Approach 2: LIFESTYLE-EMOTIONAL and Approach 3: BENEFIT-PRACTICAL. Those labels were not hardcoded. The orchestrator chose each subtask type and description at runtime, and every worker wrote to the assignment it received.